**MCP Bundles (MCPB) and `build-mcpb`**

MCP Bundles (MCPB) package a local stdio Model Context Protocol (MCP) server together with its runtime in a single `.mcpb` archive. Users can then install the server without setting up Node or Python. The `build-mcpb` skill in the `mcp-server-dev` plugin does the packaging. MCPB is the right path when the server must touch the user's machine, as in reading local files, driving desktop apps, or talking to localhost services.